A technology consultant is comparing how financial firms organize joint projects with AI companies. For one case he needs to know who does the building, who helps, and where the work takes place.

His case is the digital risk analyst, an AI teammate for risk managers that the investment firm Millennium and Anthropic were co-developing with Claude. As of August 2026, Millennium's own risk experts were the ones building it. Two groups from Anthropic, its research team and its applied AI team, were working alongside them. The location was Millennium's AI lab, which is internal to the firm. In his comparison table, the builders are the customer's domain specialists, Anthropic's staff are collaborators working next to them, and the status is in progress, since Anthropic's article of August 6, 2026 described the building in the present tense.